An integration that wants to learn when people enter and exit a Zoom meeting has a pair of webhook events to watch. The partner-built Zoom plugin for Claude, kept in the anthropics/knowledge-work-plugins repository, names them in its webhooks reference: an arrival produces `meeting.participant_joined`, described as "Participant joined", and a departure produces `meeting.participant_left`, described as "Participant left".